# Briefing: what the earnings-preview-single skill delivers

**Subject.** The `earnings-preview-single` skill in the partner-built S&P Global plugin, published in Anthropic's `financial-services` GitHub repository. It directs Claude to write an equity research earnings preview for one company.

**The file.** The last stage of the skill is Phase 8, Output. Claude is instructed to save the whole report as one HTML file in the current working directory, named by ticker and date, and then to open it in the browser:

```
open earnings-preview-[TICKER]-YYYY-MM-DD.html
```

After that, Claude tells the user the file exists and gives a summary of the key findings.

**Length and style.** Expect about 4-5 pages when printed. The writing guidelines favor bullets over paragraphs wherever possible and call for cutting anything that runs long. The register is that of sell-side equity research, meaning analytical, direct and data-driven, and no emojis are permitted anywhere in the document.

**Charts.** Every chart must be filled with actual data from MCP tool calls. The instruction is short: "Never fabricate." The skill's two permitted MCP connections are S&P Global (`kfinance`) and Kensho Grounding (`search`), and general web search is ruled out even as a fallback.

**Caveat.** The plugin's README states that the skills are provided as-is and that generated outputs and data are not guaranteed to be correct. It tells users to always verify LLM-generated outputs. The report itself must carry the line "Analysis is AI-generated — please confirm all outputs" in its header banner, its footer and the top of its appendix.